Picture a person arranging rooms for a spring workshop through an MCP server. They know Claude needs the agenda with each talk's start and end time, so they would like to supply it directly alongside the request "Book a room for each talk." Developers could build an MCP tool that fetches agendas, but then the decision to call it would rest with Claude. When the person can simply hand over the right data, the better fit is an MCP resource.